Giving coding agents API context is the stated purpose of one connector in the Claude marketplace: the Postman connector. A developer who wants that context for a coding agent can open the marketplace page for Postman and select "Add to Claude". The listing's own tagline for the connector is "Give API context to your coding agents".